A version string alone does not count as proof that a target stack works, according to the code-modernization plugin for Claude Code. Claude builds a throwaway project instead: the smallest one the stack permits, restored, built and exercised by one passing test, using the real package manager and test framework. The work happens in a scratch directory from `mktemp -d`, away from the system's code in `legacy/$system`, and is deleted afterwards. If the target fails to build there, that counts as a finding. The `modernize-preflight` command calls for this whenever a target stack was given.